**We set our own spend limit in the Claude Console and I assumed hitting it would give a 429. Our app is logging 400s instead. Is the request malformed?**

Probably not; check the message text. Once Claude API usage reaches a spend limit that your organization chose itself, requests fail with HTTP 400 and the error type `invalid_request_error`. The message opens with `You have reached your specified API usage limits`. For a limit on a workspace, it opens with `You have reached your specified workspace API usage limits`. In both cases it tells you when access comes back.

To resume earlier, raise the limit or remove it. The Claude Code workspace is an exception: its limits are checked separately and can produce a 429 with `retry-after`.